**We use Claude Haiku 5.5 with a thinking setting other than adaptive. Can we still lean on `"drop_block"` after compaction?**

No. On Claude Haiku 5.5, and on Claude Sonnet 5.5 as well, `block_binding` (the beta thinking field that holds `prefix_mismatch_behavior`) works only with `thinking: {"type": "adaptive"}`.

If you stay on another thinking setting, you have two routes for kept turns, the turns that follow the compaction block. One is to satisfy every condition for kept thinking: each compaction since the thinking was produced runs on a model with preserved thinking, kept turns directly follow the summarized messages unchanged, and `system` and `tools` don't change. The other is to remove the `thinking` and `redacted_thinking` blocks from those turns before sending them to the Claude API.